# Action Tools and Lookup Tools in the Google Compute Engine MCP Server

The Google Compute Engine plugin on the Claude marketplace is an MCP server, a server that gives Claude named tools to call. Its listing shows 24 tools. Sorting them by the verb that starts each name reveals how unevenly changing and reading are spread across resource types.

| Resource | Named for an action | Named for a lookup |
|---|---|---|
| Instances | `create_instance`, `delete_instance`, `start_instance`, `stop_instance`, `reset_instance`, `set_instance_machine_type` | three tools |
| Instance group managers | none | `get_instance_group_manager_basic_info`, `list_instance_group_managers`, `list_managed_instances` |
| Instance templates | none | `list_instance_templates`, `get_instance_template_basic_info`, `get_instance_template_properties` |
| Disks | none | `get_disk_basic_info`, `get_disk_performance_config`, `list_disks` |
| Accelerator types, machine types, images | none | `list_accelerator_types`, `list_machine_types`, `list_images` |
| Reservations | none | `get_reservation_basic_info`, `get_reservation_details` |
| Zone operations | none | `get_zone_operation` |

All six action verbs (create, delete, start, stop, reset and set) are attached to instances. The remaining eighteen names begin with `get_` or `list_`, nine of each.

Several resources have a `basic_info` tool paired with a second `get_` tool. Templates pair it with `get_instance_template_properties`, disks with `get_disk_performance_config`, and reservations with `get_reservation_details`. Accelerator types, machine types and images appear only under `list_` names, with no matching `get_` tool in the listing.